# On-Call Runbook: Getting More Evidence from a Java Service That Calls Claude

Use this runbook when a service built on the Anthropic Java SDK misbehaves and the cause is unclear. The steps are ordered from least to most code change.

**Step 1: Switch on SDK logging.** An environment variable controls it:

```bash
export ANTHROPIC_LOG=info
```

If `info` shows too little, set `ANTHROPIC_LOG=debug` for more verbose output.

**Step 2: Capture the HTTP layer.** An ordinary `create` call returns only a `Message`. Placing `withRawResponse()` ahead of any HTTP method call exposes the status code, the headers and the raw body through an `HttpResponseFor<Message>` from `com.anthropic.core.http`.

```java
AnthropicClient client = AnthropicOkHttpClient.fromEnv();

MessageCreateParams params = MessageCreateParams.builder()
    .maxTokens(1024L)
    .addUserMessage("Health check")
    .model(Model.CLAUDE_OPUS_5_6)
    .build();

HttpResponseFor<Message> raw = client.messages().withRawResponse().create(params);

int status = raw.statusCode();
Headers headers = raw.headers();
Message message = raw.parse();
```

The final line deserializes the body, so code that expects a `Message` can keep working while the status and headers are recorded.

**Step 3: Check for a Jackson version exception.** Jackson is the JSON library that the SDK depends on, and the SDK throws at runtime when it detects an incompatible version. Look for a recent Maven or Gradle change that overrode the default version. The check can be disabled with `checkJacksonVersionCompatibility` on `AnthropicOkHttpClient` or `AnthropicOkHttpClientAsync`, but only do so when certain that the version is compatible. With the check off, the SDK carries no guarantee of working correctly.